**Planning memo: choosing a model and request path for report generation**

To: the reporting team

Our `build_report` custom tool takes several minutes, so we plan to use async tools on the Claude Messages API. The application will answer the call with a `tool_result` whose `status` is `"running"` and send the report later. These are the constraints on the plan.

*Model.* Claude Opus 4.8 and newer models support the feature:

| Family | Model IDs |
| --- | --- |
| Fable | `claude-fable-5`, `claude-fable-5-1`, `claude-fable-5-2` |
| Mythos | `claude-mythos-5`, `claude-mythos-5-1`, `claude-mythos-5-2` |
| Opus | `claude-opus-4-8`, `claude-opus-5`, `claude-opus-5-5`, `claude-opus-5-6` |
| Sonnet | `claude-sonnet-5`, `claude-sonnet-5-5`, `claude-sonnet-5-6` |
| Haiku | `claude-haiku-5-5` |

This table will age. When we evaluate a model released after it, our code should ask the Models API on the Claude API and read `capabilities.async_tools.supported` before sending a request.

*Request path.* The overnight reports that run through batch processing can't adopt async tools, since the two aren't available together. Compaction on demand is excluded in the same way. Five other features can be combined only within limits: the `thread` field, server tools, the MCP connector, programmatic tool calling and server-side fallback. Anyone whose design uses one of them should review those limits first.

*SDK.* We should be on the latest SDK version, which has types for the `status` field and for the wait tool, the tool that Claude calls to pause until a result arrives. An older installed version may lack both. Async tools need no beta header of their own.